# Design note: deciding where a Claude Tag credential is sent

**Context.** Our Claude Tag Bundle holds a credential for the billing service. Claude Tag attaches that secret to the requests a session makes to the service and withholds it from the session. Two fields of the Claude API's beta Update Bundle Credential endpoint control which requests receive it.

**Hosts.** `allowed_hosts` names the hosts to send the credential to. It accepts between 1 and 100 entries. Each entry is either a hostname such as `api.example.com`, or `*.` followed by a domain, such as `*.example.com`.

**Paths.** `path_prefixes` names the beginnings of the paths to send it to. At most 8 entries are allowed, each starting with `/` and no longer than 128 bytes. Sending null or an empty list allows every path.

**Decision 1: always send complete lists.** Both fields are read as the whole list, not as additions. To add a second host, the request repeats the first:

```json
{
  "allowed_hosts": ["api.example.com", "reports.example.com"],
  "path_prefixes": ["/api/v1/"]
}
```

**Decision 2: treat widening as a change that needs the secret.** An update must include the secret when it lets the credential match requests that it did not match before, or when it changes a setting in `auth`. The fragment above adds a host, so the real request also has to carry the secret. The same applies to clearing `path_prefixes` on a credential that was limited to `/api/v1/`, since that opens every path.

**Decision 3: omit fields that we do not intend to change.** Our tooling leaves `path_prefixes` out of the body when paths should stay as they are, because an empty list means "all paths".